**Q: What does the hook in the engineering-workflow example plugin look like, and what does it run?**

The `hooks/hooks.json` file of the `engineering-workflow` template, in Anthropic's create-cowork-plugin skill, defines a single `SessionStart` hook. Its `matcher` is an empty string, and its `hooks` array holds one entry with `"type": "command"`, a `command`, and `"timeout": 5`. The command echoes sample team context: a "Team Context" heading followed by sprint and standup details. It refers to the ticket tool as `~~project tracker`, a placeholder for whatever project tracker the user connects.

```json
{
  "SessionStart": [
    {
      "matcher": "",
      "hooks": [
        {
          "type": "command",
          "command": "echo '## Team Context\n\nSprint cycle: 2 weeks. Standup: daily at 9:30 AM. Use ~~project tracker for ticket management.'",
          "timeout": 5
        }
      ]
    }
  ]
}
```